An organization data export from a Claude Team or Enterprise account includes more than conversations. If the organization has turned on memory, the export includes that too, even though memory is otherwise private to each individual person. An admin writing an AI use policy can state both points for the memory feature: each person's is private, and it still appears in organization data exports.